**The Cloud KMS API as a CMEK prerequisite**

The Cloud KMS API has to be turned on in Google Cloud before a key can be prepared for Claude's customer-managed encryption keys (CMEK). Enabling the API is only half of this requirement. The person doing the work also needs permission to create key rings, create keys, and set IAM policy on them, which `roles/cloudkms.admin` or an equivalent provides.